A security analyst at a mid-sized software company keeps her asset records in JupiterOne and spends much of her day looking things up there. She would prefer to type a plain question and get her answer, and to handle alerts and dashboards the same way.

The Claude marketplace lists a JupiterOne connector for this. Its listing describes it as a way to ask questions about a JupiterOne agentic security and IT asset graph, and to manage alerts, rules and dashboards, all in natural language. The graph is JupiterOne's map of cloud resources, identities, devices, vulnerabilities and the relationships between them.

To start, she opens the JupiterOne page at claude.com/marketplace/plugins/jupiterone and selects "Add to Claude". Every action taken through the connector runs with her existing JupiterOne user permissions.